A general counsel newly hired at a software firm worries that an AI assistant will hand him a generic list of laws, some irrelevant and some out of date. The cold-start-interview skill of the ai-governance-legal plugin, in Anthropic's claude-for-legal repository, is written against that outcome. Its instruction to Claude for the regulatory part of the setup interview begins in bold: "Do not assume any regulation applies."

The prescribed order has three steps. Claude first asks the user which regimes they think apply. It then researches the AI-specific regulations currently in effect or pending in the jurisdictions where the company operates, deploys AI, or has affected parties. Finally it is to verify currency, meaning it checks that what it found is still up to date. The skill gives the reason directly: "This landscape changes quickly."